The training coordinator at a consulting firm keeps a hand-edited sheet of course sign-ups and asks a developer, Anya, whether the firm's Rust reporting job could pull those records instead.

Anya can use academy enrollments in the Anthropic Rust SDK. The beta resource is `client.beta().organization().academy().enrollments()`, and it has a single method, `list(EnrollmentListParams)`. That method calls `GET /v1/organizations/academy/enrollments`, and awaiting it returns `Page<BetaAcademyEnrollment>`, a page whose items have the type `BetaAcademyEnrollment`. She tells the coordinator about the limit as well: since `list` is the only method, this resource can feed a report but has no call to create, change or remove an enrollment.

```rust
// params: EnrollmentListParams
// returns Page<BetaAcademyEnrollment>
client.beta().organization().academy().enrollments().list(params).await
```